A data analyst in Lisbon explains a spreadsheet-cleaning script aloud in Portuguese, and the text that lands in her Claude Code prompt is a jumble of unrelated English words. Her workaround so far has been to slow down and retype most of each sentence by hand.

The likely cause is a language setting. Voice dictation in Claude Code, the feature that transcribes speech live into the prompt input once `/voice` turns it on, defaults to English. When a transcription comes out garbled or in the wrong language, anyone dictating in another language should set the dictation language in `/config` first and then record. The confirmation printed when dictation is enabled shows the current choice:

```
/voice
Turned on voice mode (hold). Hold space to record. Dictation language: en (/config to change).
```

Seeing `en` there, she opens `/config` and changes the language before speaking again.